**Questions and answers: who used Claude at Montgomery County Food Bank, and with which tools**

These answers draw on the Claude customer case study about Montgomery County Food Bank, a Texas nonprofit.

*Who brought Claude in?*
Jay Martin, Marketing and Communications Manager, was an early adopter. He saw capability climbing quickly when Claude Opus 4 arrived and told President and CEO Scott Burns, after which the food bank signed up for a nonprofit license. Martin compared the experience to having a coworker to whom he could explain the food bank's mission and not have to re-explain it.

*How many people had paid seats?*
About 14 staff did. Martin kept seats for those who would go deep with tools such as Claude Cowork, and he taught each team to build a Claude project holding its own documents.

*Which tools did the teams use?*
Programs, Sourcing and Operations used Claude in Microsoft apps for slide decks, dashboards and one-pagers. Martin relied on Claude in Chrome daily to build forms and edit the website.

*What did the CEO build?*
Burns created a donor thank-you skill in Claude for Outlook. Given a donor's name, gift amount and first gift date, Claude drafted a personalized message in about a minute, and Burns read it once before sending.

*What did Claude Cowork produce for donor follow-up?*
A session that Martin left running one evening yielded a finished workflow. In it, a first gift triggers a thank-you, a one-week survey, a three-month invitation to give monthly and a one-year anniversary note. Martin estimated that the same build by hand would have taken about a day.